# Questions and answers for contributors to anthropic-sdk-python

These answers follow the CONTRIBUTING.md file of the Anthropic SDK for Python, in the GitHub repository anthropics/anthropic-sdk-python.

**I found something to improve in the SDK's documentation. What do I do?**
Open an issue to suggest the change. The documentation itself is hosted at platform.claude.com/docs/en/api/sdks/python.

**Do I have to install `uv`, the tool the repository uses to manage dependencies?**
No. A standard `pip` setup is the alternative. Check that you have the Python version named in the `.python-version` file, create a virtual environment by any method you like, and install the dependencies:

```sh
$ pip install -r requirements-dev.lock
```

**Can I install the SDK straight from the repository?**
Yes, `pip` can install it via git:

```sh
$ pip install git+ssh://git@github.com/anthropics/anthropic-sdk-python.git
```

**How does a change reach PyPI?**
If it was made through the automated release PR pipeline, it should publish to PyPI automatically. For changes made outside that pipeline, a release can be made with the `Publish PyPI` GitHub action (`publish-pypi.yml`), provided an organization or repository secret has been set up.

**I have `PYPI_TOKEN` set in my environment. May I run `bin/publish-pypi` on my laptop?**
No. Contributors are told not to publish from their own machines. That script is only for the `Publish PyPI` workflow, even when a `PYPI_TOKEN` is set.